**Q: We build on Claude through the Console and have admin access there, so I assume we can use the Plugins API to look up plugins. Is there a setting I need to flip?**

That assumption is mistaken. The Plugins API, including `GET /v1/organizations/plugins/{plugin_id}` for fetching one Plugin, is available to Claude Enterprise organizations only. A Claude Platform organization, the kind you manage in the Claude Console, does not have access to it.

There is a second exclusion to know about: organizations with HIPAA readiness enabled can't use the Plugins API either. So two things must be true before the Get Plugin endpoint is an option for you. The organization has to be a Claude Enterprise organization, and HIPAA readiness must not be enabled on it.